`max_tokens` and `server_timeout_minutes` are among the top-level fields that a resuming request may change in Resumable Messages (beta). On Claude Models on Google Cloud (Google managed) with prompt caching, any such field that does change during the turn belongs after `messages` in every request body, just as `resumption` does:

```json
{
  "messages": [...],
  "max_tokens": 8192,
  "server_timeout_minutes": 45
}
```

The Python, Go, Java, and PHP SDKs are excepted from ordering. With them, the instruction is to keep `max_tokens` identical for the whole turn.